The gotchas file of canva-creator, a skill in Anthropic's small-business plugin, lists common failure modes, and one of them is a batch of Canva designs in which a single design fails to render. The file names three ways this happens: a job error, an expired preview URL, or a rendered placeholder. It warns against showing the partial carousel anyway, because the business owner then loses trust in the remaining designs even though nothing is wrong with them.